**Lab exercise: make tools and descriptions agree**

This lab uses the Python SDK and Claude Managed Agents (beta). You will prepare two arguments, `description` and `tools`, for each member of a code-review team in a multiagent session, where a lead agent delegates to specialists.

**Part 1: a helper.** All three agents use the `agent_toolset_20260401` toolset, and all three put `"permission_policy": {"type": "auto"}` in `default_config`. The specialists differ in direction, which one function can capture:

```python
def toolset(default_on, names):
    return [{"type": "agent_toolset_20260401",
             "default_config": {"enabled": default_on, "permission_policy": {"type": "auto"}},
             "configs": [{"name": n, "enabled": not default_on} for n in names]}]

reviewer_tools = toolset(False, ("read", "glob", "grep"))
test_writer_tools = toolset(True, ("web_fetch", "web_search"))
```

The first call works as an allow-list and yields a read-only reviewer. The second works as a deny-list, so the test writer can edit and run code but lacks the web tools.

**Part 2: the lead's tools.** The engineering lead also gives up both web tools:

```python
lead_tools = [{"type": "agent_toolset_20260401",
               "default_config": {"permission_policy": {"type": "auto"}},
               "configs": [{"name": n, "enabled": False} for n in ("web_fetch", "web_search")]}]
```

**Part 3: descriptions.** The coordinator reads each roster entry's name and description when choosing whom to spawn. For a specialist, state its job, its inputs and its report. The test writer's reads: "Writes and runs tests. Give it the module path, the behavior to pin down, and the test command; it adds test files, runs them, and reports results with output."

Now write the lead's. Because its roster includes `{"type": "self"}`, add the purpose of a copy: "Plans and makes code changes and integrates specialist reports. A copy can be spawned to own one independent change."